**I set up my Managed Agents team a while back with `"type": "coordinator"`. It delegates fine, so I assumed it would also kick off workflow runs for big jobs. It never does. Is my prompt wrong?**

The prompt isn't what's blocking it. In Claude Managed Agents (beta), the older `coordinator` multiagent type has this shape:

```json
{"type": "coordinator", "agents": [...]}
```

An agent configured this way delegates only to the agents in its `agents` list, and it cannot start workflow runs. A workflow run is the server's background execution of a program, written by the agent, that runs many agents in phases. That feature, called dynamic workflows, needs the `multiagent_20261001` type:

```json
{"type": "multiagent_20261001", "workflows": {"type": "enabled"}}
```

After moving to that type, add a `system` prompt line saying when to start a run. On Amazon Bedrock the move isn't possible, because `multiagent` there accepts only `coordinator`.